After launching a Claude chatbot for its online store, a camping gear company wants to know two things: whether shoppers like it and whether it is quicker than the staff who used to answer. The developer has only anecdotes.

Two business-impact metrics cover these questions. The customer satisfaction score (CSAT) measures how satisfied customers are with their chatbot interaction and is usually collected through post-interaction surveys. Aim for 4 out of 5 or higher. Average handle time (AHT) is the average time the chatbot takes to resolve an inquiry. It has no fixed numeric target, because it varies widely with the complexity of issues. The general aim is relative: a lower AHT than human agents achieve. The developer adds a short survey after each chat and compares the bot's resolution times with the staff's.